Lucía writes code on a commuter train where the connection drops in every tunnel. She worries that launching her coding assistant at a bad moment will leave her without the plugins she installed last week.

Claude Code doesn't use the network to load plugins at session start. It reads `installed_plugins.json`, the record of each install, and takes the plugin files from the cache. Both live on disk under `~/.claude/plugins/`.

The check on marketplaces, the places plugins are installed from, comes afterward. Once the session has started, Claude Code examines the marketplaces declared in settings in the background.

For Lucía this means plugins already installed and cached load from her disk at launch. A plugin that is enabled but not yet cached is a different case, because its files still have to be downloaded.